**The "no longer shows for your organization" message**

"This control's attestation has a comment that this page no longer shows for your organization" is a refusal message on the Security posture page in claude.ai. It appears only after you click **Attest** in the dialog box, and nothing on the attestation signals it beforehand. The first step is to contact your Anthropic account team. Do not try the save again, do not ask another member to try it, and do not clear the attestation first.